**Before and after: handling `requires_action` in a Managed Agents client**

A developer built a raw HTTP wrapper around Claude Managed Agents (beta header `managed-agents-2026-04-01`). The agent had one custom tool, `run_linter`, declared with `"type": "custom"`.

**Before.** The wrapper's logic had two gaps. It read `requires_action` as the end of the job and printed whatever text it had gathered. After a first fix, it approved paused `agent.custom_tool_use` events and then waited for linter output that nothing was producing.

**What the signals mean.** `requires_action` says the agent is still mid-task and the session needs something from the client. Two replies exist: `user.tool_confirmation` answers a tool call paused for approval, and `user.custom_tool_result` delivers a custom tool's output. Allowing a custom call only grants permission. Executing the tool remains the client's job.

**After.** On `requires_action`, the wrapper works out which reply is due. For a paused call, it obtains a decision and confirms. For an allowed custom call, it runs the linter itself and then posts the output:

```bash
curl -X POST https://api.anthropic.com/v1/sessions/$SESSION_ID/events \
  -H "Content-Type: application/json" \
  -H "x-api-key: $ANTHROPIC_API_KEY" \
  -H "anthropic-version: 2026-10-21" \
  -H "anthropic-beta: managed-agents-2026-04-01" \
  -d '{
    "events": [{
      "type": "user.custom_tool_result",
      "custom_tool_use_id": "sevt_abc123",
      "content": [{ "type": "text", "text": "No linting errors found." }]
    }]
  }'
```

The linter's output goes into a `content` array as a `{"type": "text", "text": "..."}` block, the form that `user.message` and `agent.message` also use. The confirmation event is built differently, from `tool_use_id` and `result`, so the wrapper constructs it with separate code.